A log line containing `credential supplier failed` gives the reason that a self-hosted Claude Managed Agents server couldn't get a model gateway token through `oauth_exchange`. The failing part is either the HTTP callback that returns the assertion or the OAuth token endpoint. In the session, the same failure appears as a `session.error` event of type `model_request_failed_error`. That turn ends, and the session remains usable.